**Control-plane-supplied hooks**

Control-plane-supplied hooks are Claude Code hooks that Anthropic's control plane provides to a session in a self-hosted environment (public beta on Team and Enterprise plans). The runner installs them alongside your own configuration, not over it. This requires Claude Code v2.1.229 or later; older runners ignore supplied hooks. Because the hooks run `python3`, install `python3` in the runner image. The control plane fills in the scripts from fixed constants in its own deployment and never from per-session or third-party input.